**Scope in Claude data residency: from organization down to a single batch item**

Every geographic control on Claude Platform attaches to some unit, and knowing that unit tells you how far a setting reaches.

The widest unit belongs to the past. The legacy opt-out from global routing was set for an entire organization and restricted all of its requests to US-based infrastructure. Its replacement works at two narrower levels, the workspace and the request.

At the workspace level, two Console settings apply a policy to all keys in that workspace. `allowed_inference_geos` lists the geos that requests may use, and `default_inference_geo` supplies the geo when a request names none. Organizations that had opted out were migrated automatically to `allowed_inference_geos: ["us"]` and `default_inference_geo: "us"`. That pair reproduces the old behavior, so their API requests stayed on US infrastructure without code changes or any other action.

The workspace also holds a separate property, workspace geo, which covers storage at rest and endpoint processing. It is assigned at creation, it can't be altered later, and `"us"` is currently its only value.

At the request level, the `inference_geo` parameter selects `"us"` or `"global"` for one API call on Claude 4.6 and later models. The Batch API keeps this granularity: the unit is the individual request, so two requests in the same batch may specify different geos.

Claude Managed Agents adds one more unit, the agent. Placing `inference_geo` in an agent's model configuration pins the geography that serves model requests for sessions running that agent. The pin carries a price: when it is `"us"`, those model requests cost 1.1x the standard rate.